A budget analyst at an agency wanted to look up her own seat details and see how much of her allowance remained, but she worried that clicking around in an official system might change something for her colleagues. The Account portal in the Claude for Government web portal fits this need. It is meant for anyone with a Claude for Government account, and it shows a person's own account details, usage limits, and active sessions. It is a place to view your own details, not a tool for managing other people, and nothing done there affects any other user. The analyst can open her agency's Claude for Government address followed by `/gateway` in a browser, sign in, and check the **Account**, **Usage**, and **Sessions** tabs without touching anyone else's access.